A neuroscience lab manager has single-cell chromatin data from four donors merged into one object, while a colleague has just one sample. Both want to know how to tell the model which cells came from where.

The scvi-tools skill in Anthropic's Bio-Research plugin answers this for PeakVI, a deep generative model for single-cell ATAC-seq data that handles batch effects. Before the model is created, the AnnData object is registered with `setup_anndata`. With multiple samples, a batch column is added first, copied from `sample_id` or whichever column is appropriate:

```python
adata.obs['batch'] = adata.obs['sample_id']  # Or appropriate column
print(adata.obs['batch'].value_counts())

scvi.model.PEAKVI.setup_anndata(
    adata,
    batch_key="batch"  # Optional, omit for single batch
)
```

The lab manager passes `batch_key="batch"` for her four donors. The argument is optional, so her colleague with a single batch still registers the data but leaves `batch_key` out.